To work out why PPC performance has shifted materially in a Bing Ads account, whether in Search, Shopping, Performance Max or Audience campaigns, Automations.app's Microsoft Ads Optimizer plugin for Claude offers a skill that audits the Microsoft Advertising account and diagnoses the change. That skill is named microsoft-ads-account-audit.